Predicting the underscores in a Claude tool name derived from a Java class takes two questions per capital letter. Is the preceding character a lowercase letter? Failing that, is the preceding character uppercase while the following one is lowercase? A yes to either puts an underscore in front of the letter, and two noes leave it out. A capital after a digit fails both tests, which explains `s3upload` for `S3Upload`. These are the rules of tool name conversion in the Anthropic Java SDK.